claude.ai is the only place to make some edits to the access that Claude has in Slack. A script built on the Claude Tag API (beta, Claude Enterprise organizations only) can't alter the contents of every Bundle, meaning every named set of connectors, repositories, plugins, credentials, and domains. The exceptions are the Bundles that the API can't change, and someone has to edit those in claude.ai. Deleting any Bundle is likewise possible only there.